Runner tokens and session tokens in Claude Code can be revoked without being named individually: when the credential they were delegated from is a runner pool key and that key is revoked, all of them are revoked too. In the Claude Compliance API, the `claude_code_credential_revoked` activity describes the target itself rather than every token the cascade reached, and the kind value for that target is `runner_pool_key` in the `credential_type` field.